Lucía trains new hires at a hotel group with staff in Madrid and Munich. Her German colleagues hear a Claude Academy course in German, while the same course on her Spanish page plays in English, and she wonders whether something is broken.

Nothing is. Claude Academy dubs most videos in two courses, Claude 101 and AI Fluency: Framework and foundations, into German, French, Japanese, and Korean. Spanish is not among the dubbed languages. Almost everywhere else, Spanish and Chinese pages included, the video plays in English.

Her Madrid trainees still have help: when a video has a transcript, it sits under the player and is usually translated. The Munich staff will also hear English in most other courses.